**`~/.claude/plugins` in Claude Code**

`~/.claude/plugins` is the directory for installed Claude Code plugins. It contains cloned marketplaces, installed plugin versions, per-plugin data, and the install record, a file named `installed_plugins.json`. The `claude plugin` commands manage this content. One subdirectory has a specific role: plugins synced from your claude.ai account download into `~/.claude/plugins/synced/`.